**Q: Where does the Claude Cookbook classifier's vector database live between sessions, and when is it written?**

It lives in a pickle file, `./data/vector_db.pkl`. The Python `VectorDB` class in "Classification with Claude" has a `save_db()` method that writes three things: the embeddings, the metadata, and the query cache (previously computed query embeddings) serialized with `json.dumps`. That method runs after `load_data` embeds new data and again at the end of every search, so newly cached queries are persisted too.

`load_db()` restores all three and parses the cache with `json.loads`. If the file is missing, it raises a `ValueError` telling you to use `load_data` to create a new database. The normal setup is two lines, where `data["train"]` holds the labeled training tickets:

```python
vectordb = VectorDB()
vectordb.load_data(data["train"])
```